**Worked example: removing a route from an MCP tunnel Helm release**

A team runs an MCP tunnel for Claude Platform (research preview) with Anthropic's Helm chart. Its `gateway.config.routes` map holds two keys, `docs` and `search`, and the search server is being retired. The team deletes the `search` line from `values.yaml`, which leaves this fragment:

```yaml
gateway:
  config:
    routes:
      docs: http://docs-mcp.internal:8080
```

A route edit is a routine change, like a new replica count or a NetworkPolicy adjustment, and it is applied with an ordinary upgrade:

```bash
helm upgrade mcp-tunnel \
  oci://us-docker.pkg.dev/anthropic-public-registry/charts/mcp-tunnel \
  --version 2.1.0 \
  -n mcp-tunnel \
  -f values.yaml
```

Two details of the command matter. It carries `--version 2.1.0`, because an upgrade without `--version` can pull a newer chart than the team intended. It also passes the whole `values.yaml` with `-f` and avoids `--reuse-values`. Helm deep-merges values, and that merge can silently fail to drop a deleted route, so the `search` entry might survive. Keeping one complete values file avoids the problem.

The team then checks the remaining route end to end. It places `https://docs.<your-tunnel-domain>/<path>` in a Messages API request (a Managed Agent session works too), where `docs` is the route key and `<path>` is the path at which the docs MCP server serves. Should that call fail, the next step is `kubectl -n mcp-tunnel logs deploy/mcp-tunnel -c mcp-proxy`, followed by the same command with `-c cloudflared` to see the other container's output.